# Change request: Entra ID authentication for a Kubernetes install of self-hosted Claude Managed Agents

**Summary.** Our self-hosted Claude Managed Agents servers run on Kubernetes and send model calls through a model gateway (`inference.provider: gateway`). The gateway has an app registration and accepts Microsoft Entra ID tokens. This request sets the credential block.

**Options considered.** `inference.credentials.supplier` (`CMA_INFERENCE__CREDENTIALS__SUPPLIER`) is required for a gateway and has no default. It takes one of three values:

- `env`, for one long-lived key.
- `oauth_exchange`, for short-lived tokens.
- `azure`, for Entra ID tokens issued to the server's own Azure identity.

We chose `azure` because it matches what the gateway validates.

**Proposed settings.** On Kubernetes, the settings file is the `server.config` value of the server Helm chart. Add this block to it:

```yaml
inference:
  credentials:
    supplier: azure
    azure:
      scope: "<application-id>/.default"
```

The `azure` supplier requires `scope`, the scope for which the server requests tokens. Its value is the application ID, or the application ID URI, of the gateway's app registration with `/.default` at the end.

**Left at defaults.** The gateway reads the `Authorization` header and expects `Bearer` before the token. Those are the defaults of `inference.credentials.send_as.header` (`CMA_INFERENCE__CREDENTIALS__SEND_AS__HEADER`) and `inference.credentials.send_as.scheme` (`CMA_INFERENCE__CREDENTIALS__SEND_AS__SCHEME`), so neither appears above.

**Risk.** If the gateway later reads a different header, changing `send_as.header` alone removes the `Bearer` word, because the default under any header other than `Authorization` is no scheme. Set `send_as.scheme` in the same change if the gateway still expects one.